**Breaking health indicators down by sex, age, residence, and wealth**

A question about fertility or child health often calls for figures split by population group, not a single total. Sex, age, residence, and wealth are the breakdowns available for results from one Model Context Protocol (MCP) integration on the Claude marketplace, whose stated topics include mortality, family planning, nutrition, fertility, and maternal and child health, among others. That integration is the Demographic and Health Surveys (DHS) MCP, which draws on the DHS Program's public aggregate-indicator API.